Claude Opus 4.7, Claude Opus 4.8 and Claude Opus 5 each spent $8 to $15 USD per task on Terminal-Bench 3, a terminal-agent benchmark that Anthropic ran on Claude Managed Agents at `high` effort. The costs use list prices with the 5-minute prompt cache lifetime. Of its 148 attempts, Claude Opus 4.7 finished 11 at its output cap.